**Q: Our logs show Claude Sonnet 5.5 launching subagents to re-check work it had already finished, then fixing nearby code. We're on `xhigh`. Is something broken?**

No, this is how Claude Sonnet 5.5 can behave at `xhigh` and `max` effort, where it is especially thorough. Once a task is complete, it can begin its own rounds of review and verification, and it sometimes uses subagents for them if your harness provides subagents. It can also make related fixes that it noticed while working.

The extra passes take more time and more tokens. Run routine work at `high` effort or below, where this behavior is rare.